**Q: Which account-level Zoom Team Chat endpoints list, invite and remove channel members?**

They are on `/chat/users/{userId}/channels/{channelId}/members`, under the Chat Channels (Account-level) tag of the Zoom Team Chat API. The Team Chat reference in the partner-built Zoom plugin for Claude (anthropics/knowledge-work-plugins) lists four operations:

```
GET    /chat/users/{userId}/channels/{channelId}/members
POST   /chat/users/{userId}/channels/{channelId}/members
DELETE /chat/users/{userId}/channels/{channelId}/members
DELETE /chat/users/{userId}/channels/{channelId}/members/{identifier}
```

GET lists the channel's members (`listChannelMembers`) and POST invites members (`inviteChannelMembers`). The first DELETE is a batch removal from a user's channel (`batchRemoveUserChannelMembers`). The second DELETE, with `{identifier}` appended, removes a single member (`removeAChannelMember`). These paths need both a user ID and a channel ID.